**A private-preview route to posture management for Claude Enterprise**

Visibility into assets, identities, and activity, together with policy enforcement, data security, and security posture management, can be extended to Claude Enterprise without teams leaving their existing workflows. These capabilities belong to the AI security features of Netskope One, and Netskope links Claude Enterprise to them by way of Anthropic's Claude Compliance API. Availability is the condition to keep in mind, since the offering is in private preview.